# Lab: watching a throwaway memory store go through archive and delete

Use a disposable store for this exercise, because two of the steps can't be reversed. It covers memory stores in Claude Managed Agents (beta) with the Python SDK; `client` is the SDK client and `store` is the disposable store. Code that sets beta headers explicitly sends `agent-memory-2026-07-22` on memory store calls, or `managed-agents-2026-04-01` on Amazon Bedrock. Sending both returns a `400` error on the Claude API.

A store supports six operations: `create`, `retrieve`, `update`, `list`, `archive` and `delete`. The lab exercises the last three.

**Step 1: list.** Loop over `client.beta.memory_stores.list()` and find the store among those in the workspace.

**Step 2: archive.**

```python
client.beta.memory_stores.archive(store.id)
```

The store is now read-only and can't be attached to new sessions. No unarchive operation exists, so the state is final.

**Step 3: list again.** The default listing no longer shows the store, since archived stores are excluded unless requested.

**Step 4: ask for archived stores.**

```python
for memory_store in client.beta.memory_stores.list(include_archived=True):
    print(memory_store.id, memory_store.name, memory_store.archived_at)
```

The store reappears with its `id`, `name` and `archived_at`. Readers working in Java or PHP set `includeArchived` to `true`, and those in C# or Go set `IncludeArchived`.

**Step 5: delete.** Call `DELETE /v1/memory_stores/{memory_store_id}`, which is `client.beta.memory_stores.delete()` in Python and `client.beta.memoryStores.delete()` in TypeScript. The deletion is permanent. All of the store's memories go with it, and so do all of its versions, the immutable records of each memory change.

**Check your understanding.** Which step removed data? Step 5 did. Step 2 froze the store for good and hid it from default listings, whereas step 5 took away the store, its memories and its history.